Nobody at the translation agency touched a setting, yet its log tool shows that a security control's attestation, the value recorded for it on Claude's Security posture page, ended by itself. The developer who owns the integration is asked to find who broke something.

There may be no one to find. The event is an `org_security_control_attestation_updated` activity with `action` `lapsed`, from the Activity Feed of Claude's Compliance API. It means that the check result or the control's current value differs from the one the attestation was saved against. The current value can change with no setting changed, for example when Anthropic rewords it.

Two details help in reading the event. Its `status` is the value that ended, which can be `completed`, `accepted_risk`, or `control_failed`. The activity can also come later than the change that caused it, so the investigation should look before its timestamp.